`repository_writable` is an error code that the beta Claude Tag API sends with HTTP status 400. It is returned when an entry added to `read_only_repositories` names a repository that the Bundle grants write access to, and the request leaves `repositories` out. The details object, `BetaRepositoryWritableErrorDetails`, lists each such entry as sent, in the order sent.

```
BetaRepositoryWritableErrorDetails
  error_code: "repository_writable"
  repositories: array of string
```